A backend engineer at a travel-gear store has an idea: send only the order tools when a customer asks about an order, and rewrite the system prompt to match each request. He checks it against the reference design first.

The commerce-architecture skill of the commerce-builder Claude Code plugin, from Anthropic's anthropics/commerce-agents repository, lists this under "Do not": a commerce agent should not vary `tools[]` or the static prompt by request. For this rule it points to the commerce-prompt-caching skill. In the reference loop the model reads a cached prompt on each turn.

The design holds those bytes steady elsewhere too. A system not wired yet is a method that fails while its tool stays registered. A system the business lacks is removed by an `enable_*` switch, and the bytes are then fixed for that deployment.